# Turning off Claude Code hooks, and why some keep running

Hannah is debugging odd behavior in Claude Code and wants her automatic scripts out of the picture for a while. Her first idea was to cut the whole `hooks` block out of her settings and paste it back later.

One setting handles this without deleting anything. To disable hooks, the user-defined commands Claude Code runs at lifecycle points, she adds this to a settings file:

```json
{ "disableAllHooks": true }
```

Two things can leave hooks active. First, Claude Code uses whatever value remains once settings precedence has been applied, so a project's settings file can override the value in Hannah's own settings. Second, hooks that an administrator configured in managed settings continue to run unless `disableAllHooks` is set in the managed settings as well; her personal setting cannot switch those off.